Conductor's listing in the Claude marketplace gives guidance on when its MCP server, a server of tools that Claude can call, should be used. It says to invoke the server "when users request share of voice, competitive benchmarking, or AI search insights, specifically looking for citations, brand mentions, and market share." Conductor supplies proprietary metrics on a brand's visibility, sentiment and rankings in traditional and AI search.